**Design note: reaching local files and apps from Claude Desktop**

Claude Desktop offers two features that bring Claude to material on a user's computer, and they serve different purposes.

**Desktop extensions** are installable packages, comparable to browser extensions, and technically they are local MCP servers for Claude Desktop. One click connects Claude to local files, calendars, emails, or messaging apps. Users browse a curated directory of verified extensions, with options such as filesystem access and iMessage. Security rests on code signing, encrypted storage for sensitive data like API keys, and enterprise policy controls. To open the directory, go to Settings > Desktop app and select "Manage" next to Extensions, or Settings > Extensions in the older layout.

**Claude Cowork** is for handing off work. It offers Claude Code's agentic capabilities without a terminal, accesses local files directly with no manual uploads, and runs long tasks such as organizing files, synthesizing research, or generating documents. It's available on Pro, Max, Ultra, Team, and Enterprise plans on macOS, Windows, and Linux (beta).

**Interface variation.** Some users won't see "Chat" and "Cowork" options in the message box. They have the new Claude experience, in which any conversation can do what Cowork does and tasks run in the cloud. Claude Desktop must still be open for tasks that use files or apps on the computer.

**Distribution.** A developer who builds a local MCP server and wants it in the directory uses the desktop extension submission form. Plugins and remote connectors go through the developer portal instead.